**Q: I'm building on Zoom Phone with Claude. Does Zoom's Claude plugin have anything on which phone APIs are being retired and what to move to?**

Yes. The Zoom plugin is a partner-built Claude plugin in the anthropics/knowledge-work-plugins GitHub repository, and its phone skill includes a reference file for this purpose:

```
partner-built/zoom-plugin/skills/phone/references/deprecations-and-migrations.md
```

The file, titled "Deprecations and Migration Notes (Zoom Phone)", has four parts. It opens with a deprecation timeline extracted from the docs. An API migration map pairs older endpoints with their replacements, and a webhook migration map shows how event names change. The last part is a compatibility strategy, which covers storage fields, adapters for old and new field names, and naming for new work.